**Worked example: checking a project folder against Claude's file list**

Suppose a data engineer keeps a project in a folder on a Windows laptop and wants Claude's help with it. The folder holds Python scripts, a few TypeScript files, SQL queries, a shell script, a YAML config file, a TOML file, a Jupyter notebook, a Markdown readme and a CSV export. Each can be checked against the file types that Anthropic's Claude product overview page says Claude can understand.

**Code.** Anthropic says that Claude understands "pretty much any programming language." The named examples include Python (.py), JavaScript (.js), TypeScript (.ts), React (.jsx, .tsx), Java, C/C++, Go, Rust, Ruby, PHP, SQL and shell scripts. All of the engineer's code is covered.

**Config and notebook.** The data and config group lists YAML (.yaml, .yml), XML (.xml) and TOML (.toml). Jupyter notebooks (.ipynb) have their own entry. Those three files are covered too.

**Readme and export.** Markdown (.md) and CSV (.csv) belong to the documents and text group, alongside Word (.docx, .doc), PDF (.pdf), plain text (.txt), HTML (.html), JSON (.json) and TSV (.tsv).

**Location.** Every format is on the list, which leaves the question of how Claude reaches the folder. Web and mobile can't reach folders and applications on a user's own computer, and the desktop app adds that access. It is available for macOS, Windows and Windows (arm 64). Because this work lives on the laptop, Anthropic's advice is to start with the desktop app.